`Config dir`, a value shown by `ant auth status`, is the folder the Anthropic CLI uses for login profiles. Set `ANTHROPIC_CONFIG_DIR` to it when a Claude API SDK misses an `ant auth login` profile or finds an older one, with a miss showing up as a 401 or a credential error. Two cases cause the mismatch. On Linux and macOS with `XDG_CONFIG_HOME` set, `ant` uses `$XDG_CONFIG_HOME/anthropic`, but the Python, Java, Ruby and PHP SDKs read `~/.config/anthropic/`. On Windows, the PHP SDK before 1.11.0 also looks in a different folder from `ant`.